**What enters Claude's context: four changes in Claude Code 2.1.69 and 2.1.70**

The context of a Claude Code session includes the system prompt, instruction files, tool results and the conversation. Two consecutive releases changed how each of these is handled.

The system prompt carries built-in instructions for commit and PR workflows. Version 2.1.69 made them removable through either the `includeGitInstructions` setting or the environment variable `CLAUDE_CODE_DISABLE_GIT_INSTRUCTIONS`.

Instruction files became observable in that release too. A new hook event, `InstructionsLoaded`, fires whenever CLAUDE.md or `.claude/rules/*.md` files are loaded into context. Hook events also gained two identifying fields: `agent_id` for subagents, and `agent_type` for subagents and `--agent`. Status line hook commands running in a `--worktree` session began to receive a `worktree` field, which holds the name, path, branch and original repo directory.

Tool results changed for binary data. When a tool from an MCP (Model Context Protocol) server returned a PDF, an Office document or audio, raw base64 used to land in the conversation context. Claude Code 2.1.69 instead decodes the bytes and writes them to disk under the correct file extension. WebFetch likewise saves binary responses alongside the summary it produces.

The conversation is affected by compaction, the step that summarizes it. In 2.1.70 the summarizer request began to keep images, which permits prompt cache reuse and makes compaction both faster and cheaper. Two interface improvements shipped in the same version: `/rename` works while Claude is processing rather than being silently queued, and the prompt input re-renders about 74% less during turns.